# Credits and refunds on paid Claude plans

Refund rules for paid Claude plans begin from a default: payments are non-refundable unless Anthropic's Consumer Terms of Service expressly provide otherwise or the law requires it. Two kinds of credit can be involved when a plan ends, and they are treated differently.

**Monthly API credits** are credits that can be claimed on a Max, Ultra, or Team plan. When such a plan is refunded, no new credits are issued. Credits already received are not taken away at that point. They can be used until they expire, and they can't be refunded.

**Prepaid usage credits** on an individual account are refunded when the user upgrades from Pro, Max, or Ultra to a Team plan. The upgrade also cancels the individual subscription automatically and returns a prorated refund for the unused portion of the billing period, with no manual request needed. Subscriptions bought through the Apple App Store are an exception to this path, because they can't be upgraded to Team in place and their refunds come from Apple.

The move to Team affects monthly API credits too. For a user who claimed them on Max or Ultra, the Max/Ultra link ends with the upgrade. Claiming then becomes a task for a Team Owner or Primary Owner, who can claim the team's credits once the Team plan has been active for seven days.